**Q: I want Claude to fix one specific card in my Claude Design prototype, but describing "the third box on the left" in chat is awkward. Can I just point at it?**

Use a comment, which is meant for changing one element:

1. Turn on comments.
2. Click the element you want changed.
3. Write what you want.
4. Keep "Send to Claude" checked.

Claude makes the change and replies in the comment thread, so look there for its answer. The change saves as it is made, since Claude Design has no Save button. For something larger than one element, such as a new state or another alternative, ask in the conversation instead.